A chief of staff owes the directors a quarterly write-up and also has a customer call to prepare for the next morning. He is tempted to type a few words for each and hope.

The illustrative examples in Anthropic's Claude Cowork Product Guide rate "Draft a board update" and "Help me get ready for tomorrow" as less effective prompts. The effective document prompt points Claude Cowork to the template at /Templates/Board Update Q1.docx for structure, a "Q2 KPIs" sheet for metrics, and the last three weekly updates for tone and recent context. It ends, "One page, no jargon."

The effective meeting-prep prompt names notes from the last two calls, open feedback items, and a month of Slack threads. It then specifies the deliverable: "a one-page brief: where we left off, what they're likely to ask, what I should push on." Both prompts identify specific files and define the result.